**Q: Cowork run is way off, not just a little. Options?**

When a Claude Cowork run is substantially off track, you can stop the run, refine the prompt, and start again with what you've learned. To refine it, check the three things a good Cowork prompt names: the deliverable (its format and length), the inputs (folder, channels, date range, application), and any nuances Claude needs to get the job done.

Stopping is not your only tool. For a wrong source, format or tone, you can interrupt mid-task and redirect Claude, which costs little because Cowork is built for course corrections. In either case, you don't have to wait for Claude to finish before acting.